# Code review: a screenshot tool for Claude, written with the Anthropic Python SDK

The submitted change defines a tool with the Anthropic Python SDK's `@beta_tool` decorator. The helper `capture` is the author's own function.

```python
@beta_tool
def take_screenshot(url: str) -> str:
    """Take a screenshot of a URL."""
    result = capture(url)
    if result.error:
        raise RuntimeError(result.error)
    return result.data
```

**Comment 1: the failure screenshot is thrown away.** `RuntimeError` is a plain exception, so the model gets only its `repr()` as a text error. Yet `result.screenshot` holds an image of the failed page. Raise `ToolError` with a list of content blocks, one text and one image, so the model receives both:

```python
from anthropic.lib.tools import ToolError

if result.error:
    raise ToolError([
        {"type": "text", "text": f"Failed to load page: {result.error}"},
        {"type": "image", "source": {"type": "base64", "data": result.screenshot, "media_type": "image/png"}},
    ])
```

**Comment 2: logging will change.** As submitted, every failed page load is logged, because the SDK logs plain exceptions raised by tools. After the rewrite those entries stop. A `ToolError` counts as an intentional error response and is left out of the log.

**Comment 3: a larger goal calls for a toolset.** If Claude is meant to operate a real browser, the SDK has a browser toolset, used by subclassing `BetaAbstractBrowserToolset20260801`. For controlling a desktop there is the computer toolset, whose base class is `BetaAbstractComputerToolset20260801`. Each class has an async twin.

**Comment 4: the image trick does not carry over.** The rewrite in Comment 1 works because this is a function tool. Raised from either of those toolsets, the same `ToolError` would deliver its text block and not its image block, so the text would need to describe the failure without help from the screenshot.